"I want one place to see which launch tasks are behind, because right now they're spread across three spreadsheets." A message like this, sent in any Claude conversation, states both a purpose and an obstacle. Questions from Claude often follow, covering things like the intended users and what must be displayed; when none come, the person asks Claude to interview them. After the idea has settled, a direct instruction such as "Build this as an artifact" tells Claude to build it. The interactive page that results is a custom artifact.